A retired maths teacher has an idea about when to buy and sell a currency pair, and she wants to know how it would have done on past prices. She does not write code and would rather explain the idea in ordinary sentences. TextToQuant, a plugin listed in the Claude marketplace, is built for this. It runs backtests, which are tests of a trading strategy against real market data, on strategies written in plain English. What comes back is a graded report with honesty flags, markers that point out weaknesses in the test. She adds the plugin from its marketplace page with the Add to Claude link and then describes her strategy in words.